**How much can an agent do to a memory store in Claude Managed Agents if I accept the defaults? Could it remove files, and would I have any record?**

By default a store is attached with `access: "read_write"`, which lets the agent create, edit and delete files under the mount at `/mnt/memory/<store-name>/`. Those changes are real: they persist back to the memory store (public beta), the file collection shared across sessions.

You do get a record. Agent writes produce memory versions, immutable `memver_...` snapshots, just as your own `memories.update` calls do. Timing differs on self-hosted sandboxes, where the agent works on a synced local copy and other sessions see its writes only after sync. To keep a store unchanged, attach it with `"read_only"`.